**Who decides who sees a Claude project**

Opening a private Claude project to a whole organization, sharing it with selected colleagues, changing someone's permissions and taking access away are all decisions about who can see and use the project. On Claude for Work plans (Team and Enterprise), where projects can be shared, these powers belong to the person who made the project. That role, the project creator, is the top permission level of three and has control over everything in the project.